# Lab Exercise: Predict the Origin of Each Span

OpenTelemetry (OTel) tracing from the Claude API and the Anthropic SDK follows Messages API requests, tool uses and Managed Agents sessions. Developers use it to debug requests that fail or run slowly and to watch latency and token spend. A span is one step in a trace. This exercise practices deciding which kind of tracing, SDK or API, records each step.

**Scenario.** An invoice assistant on Claude Platform on AWS, built with the Anthropic SDK, does the following:

1. Uploads a file.
2. Uses a server tool.
3. Uses a tool through the MCP connector.
4. Runs a client tool with the tool runner.

**Answers.**

| Step | SDK tracing alone | API tracing alone |
| --- | --- | --- |
| File upload | Recorded | Missing |
| Server tool | Missing | Recorded |
| MCP connector tool | Missing | Recorded |
| Client tool | Recorded | Missing |

**Reasoning.** The API itself runs server tools and MCP connector tools, so they fall to API tracing. Client tools under the tool runner fall to SDK tracing, and a tool in a self-hosted sandbox would too. The upload counts among other requests from the SDK, which need SDK tracing, alone or combined.

**Follow-up: how can all four steps be seen?** Enable both kinds. A request's SDK and API spans then land in one trace. The team must complete both setups and have the Admin permission. Claude Platform on AWS qualifies; the only other platforms supporting the combination are the Claude API and Claude Models on Google Cloud (Anthropic managed).